# Troubleshooting: A File From a Cowork Task Is Missing on the Device

**Applies to:** Chat and Cowork in Claude Desktop on Claude for Government.

**Symptom.** During a Cowork task, Claude ran a shell command that wrote its output to a path under `/tmp`. The user searches the workstation afterward and finds no such file.

**Cause.** Shell commands in Chat and Cowork run inside the sandbox, a dedicated local virtual machine. From there, a command can write to just two kinds of location on the device: the folders attached to the task, and the task's working folder. Anything written elsewhere in the virtual machine, including under `/tmp`, does not show up in any folder on the device.

**Fix.** Attach the folder where the results belong to the Cowork task, then ask Claude to save the files in that folder.

**Other places to look.** If a file was saved on the device but its location is unclear, check the places where Claude creates files, which include these:

- A folder that the user attached to a Cowork task.
- The working folder that every task or conversation has inside the application data directory.
- The user files directory, used for artifacts (interactive pages that Claude writes). Its default is `~/Claude`.

The application data directory depends on the operating system:

| Platform | Path |
|---|---|
| Windows | `%LOCALAPPDATA%\Claude-3p` |
| macOS | `~/Library/Application Support/Claude-3p` |
| Linux | `~/.config/Claude-3p` |